A high volume of repetitive queries is one of the indicators that Anthropic's customer support agent guide gives for automating parts of a support process with a large language model (LLM) such as Claude. Claude excels at working through a large number of similar questions efficiently. Once it takes on that load, human agents are free to spend their time on more complex issues.